The `journal-entry-prep` skill in Anthropic's Finance & Accounting plugin defines an unbalanced entry as one whose debits do not equal its credits, noting that the system should prevent this but manual entries still need checking. It defines a wrong-sign error as a debit entered as a credit or vice versa. A wrong-account error means posting to an incorrect GL (general ledger) account, especially where account codes are similar.